A request such as "like PN-4402-A but 10 mm longer", sent with a drawing, names another part's CAD model as the place to start. In the claude-for-manufacturing plugin, the design step opens that earlier model, applies the changes and saves a new document, leaving the original untouched. Lacking the earlier model, `rfq-to-quote` falls back to building from the drawing (`C2`) and reports the fallback. The intake form labels this kind of line with `geometry_path` `B`.